**Q: Terms first or new org first? We want Legacy ZDR to carry over.**

**A:** Accept the terms first. Suppose the organization that carries your customers' traffic has Legacy zero data retention (Legacy ZDR) for the whole organization. That setting is copied to a new internal organization, the separate one for your staff's use of Claude, only if you accept the Enterprise Frontier Safeguards (EFS) terms before creating it. Create the organization first and the condition for the copy isn't met.

When the portal says it is copying ZDR, wait until Legacy ZDR is on in the new organization, since requests sent from it earlier are retained. EFS is in beta.